**Can my UI count on seeing each argument of a strict tool call as Claude streams it?**

Don't build on that. Strict tool use on the Claude API means setting `strict: true` on a tool, which guarantees schema validation on tool names and inputs. When you stream the response, a strict tool's input has two possible delivery patterns: the parameters can come through one at a time, or the entire input can arrive together at the end of the call. A progress display that expects parameters to trickle in may show nothing until the call finishes. Write the handler so it works with either pattern. Check the stop reason in the `message_delta` event before you use the input.